Support staff at a software vendor paste identifiers into an admin form that puts away finished threads of Claude Managed Agents on Amazon Bedrock. The tool's maintainer keeps seeing session IDs such as `sesn_011CZkZAtmR3yMPDzynEDxu7` entered in the thread box, and he wants the form to catch that before any request goes out.

In the beta Managed Agents API on Amazon Bedrock, the ID of a session thread, an execution thread within a session, begins with `sthr_` and matches this pattern:

```
^sthr_(local_)?01[1-9A-HJ-NP-Za-km-z]{22}$
```

After the prefix comes an optional `local_`, then `01`, then 22 characters from the bracketed set. The pattern covers both `id` and `parent_thread_id` on the thread object, though `parent_thread_id` is null for the primary thread. He adds the pattern to the form that feeds `thread_id` into Archive Session Thread.